Hiding thinking text in a Claude Messages API response doesn't lower the cost, because the control for it governs only the text placed in thinking blocks. Generation, billing and the signature stay as they were. That control is `thinking.display`, and a conversation can switch its value between requests. It can't force a block to appear: when Claude skips thinking, none is returned. It also can't be combined with every type, so this request fragment returns a 400 error, as would the same with `"between_tools"`:

```json
{
  "thinking": {"type": "disabled", "display": "summarized"}
}
```